**Q: Writing an architecture decision record on calling Claude via Apple's framework. What belongs under "known limitations"?**

For Claude for Foundation Models, Anthropic's beta Swift package, six Messages API features are named as unavailable:

1. Prompt caching controls (caching itself is applied automatically, but TTL and breakpoint placement can't be configured)
2. Stop sequences
3. Batch processing
4. The Files API
5. Token counting
6. Beta headers

Record the general rule next to that list, because the six are examples and not the full set. The package exposes only what Apple's Foundation Models provider protocol can express, so any other feature lacking a representation in that protocol is missing too. Note as well that the package's APIs might change during the beta.